A data analyst setting up a research chat demo stares at her settings file and wonders which values she must fill in. She signed in on the command line earlier and has no key to paste. For the Chat SDK × Claude Managed Agents quickstart (`managed-agents/chat-sdk` in the anthropics/claude-quickstarts repository), only two variables are required.

`CLAUDE_AGENT_ID` identifies the analyst agent, and `CLAUDE_ENVIRONMENT_ID` identifies the agent's sandbox environment. Both are printed by `npm run setup`, the one-time provisioning command. `ANTHROPIC_API_KEY`, an API key from platform.claude.com, is optional: after `ant auth login`, the SDK discovers the CLI credentials, so she can leave it out. The values go in `.env`, because the quickstart's npm scripts read every setting from that file via `--env-file-if-exists`.